An architecture firm's infrastructure lead already manages encryption keys in Google Cloud KMS for her storage and databases. She would like the firm's drawing-review assistant to use one of those self-managed keys as well.

Customer-managed encryption keys (CMEK) fit this goal, and Claude Models on Google Cloud (Anthropic managed), the Anthropic-run Claude API reached through a Google Cloud project, supports CMEK with Google Cloud KMS keys. The process begins with a person, then moves to the Console:

1. She contacts her Anthropic account representative to turn on CMEK for the Anthropic organization that account setup created.
2. She opens the Claude Console.
3. She creates, adds, verifies, and attaches the key by following the guide titled "Set up CMEK with Google Cloud KMS". For the steps that happen in the Claude Console, the guide's **Claude Platform** tab is the one to use.